**How to read an agent's `web_fetch` settings with the Anthropic Terraform provider**

The Anthropic Terraform provider, published as `anthropics/anthropic` and currently in public beta, includes a data source called `anthropic_beta_agents` that lists Claude Managed Agents agents under `items`. The steps below cover the `web_fetch` tool's config, in which every attribute is read-only.

1. Locate the config. Its schema path is:

```
items.tools.agent_toolset_20260401.configs.web_fetch
```

2. Check `enabled`, a Boolean.

3. Read the two domain lists, `allowed_domains` and `blocked_domains`. Each has the type List of String.

4. Read `max_content_tokens`, which is a Number.

5. Inspect `url_sources`. This Attributes block states which sources contribute URLs that the tool may fetch, and it always comes in the object form. A null value means that it was not set, and an unset `url_sources` allows every source. Null should not be read as a sign that fetching is blocked.

6. Inspect `permission_policy`, the Attributes block that holds the permission policy for tool execution. This completes the six attributes of `web_fetch`.

A block with the same name, `permission_policy`, appears on the sibling `glob`, `grep` and `read` configs of `agent_toolset_20260401`. On those three tools it contains the read-only nested attributes `always_allow`, `always_ask` and `auto`. The schema shows no fields inside any of the three, so a path such as `items.tools.agent_toolset_20260401.configs.grep.permission_policy.auto` has no documented attributes below it.